**I reported blocked navigations and dismissed dialogs in `state_changes`, but they aren't in the `browser_state` block Claude receives. Is that a bug?**

That's the intended behavior of the beta browser toolset in Anthropic's Python and TypeScript SDKs. `BetaNavigationRefused` (a navigation your request hook blocked) and `BetaDialogDismissed` (a native dialog your driver dismissed) aren't API state changes. The SDK passes them to Claude as text placed outside the `browser_state` block.

All refused navigations collapse into one line, and that line contains no URL. Dismissed dialogs get a line each for the first three, followed by a count of the rest. Five dismissed dialogs in one report would therefore give Claude three lines plus a count covering the other two.